Someone tracing ancestors in a family-tree chat app asks about a great-grandfather and then watches an empty screen while Claude Sonnet 5.5 searches record after record. The app displays only `text` blocks, so most of the model's running commentary never appears.

Claude Sonnet 5.5 does write that commentary. Between tool calls, it leaves user-facing notes about what it just found and what it will do next. A brief remark arrives as `text`, but a note that runs past a sentence or two arrives as a progress-update `thinking` block. With `thinking.display` at its default, the text of those blocks is empty. A client that shows only `text` can therefore look silent through a long agentic turn. The gap matters most in chat interfaces and other products where people watch the work as it happens.